A veterinary clinic receptionist opens Claude one morning to draft appointment reminders and notices a small tag beside one of the tools she uses. A coworker's screen shows a different tag on another tool. She wonders whether either one means the tool is broken.

Neither tag means that. Anthropic offers some Claude features in beta or in research preview before they become generally available, and those two labels are what she is seeing. Both tell the user that the feature is still evolving. They are not interchangeable, though, because each one describes a different stage of development. To judge how settled a labeled Claude feature is, she should read which of the two words appears on it: research preview marks the earlier stage, and beta marks the later one.